Leads from a telecom reseller's inbox pass through a Java service that must hand each one to a downstream system as a JSON string. The developer wants a typed object first, to check a field, and JSON text afterward. Structured outputs on Claude Platform make Claude's reply follow a schema, and the Claude Java SDK parses it into the class given to `.outputConfig(ContactInfo.class)`.

When `params` is a `StructuredMessageCreateParams<ContactInfo>`, `client.messages().create(params)` returns a `StructuredMessage<ContactInfo>`:

```java
StructuredMessage<ContactInfo> response = client.messages().create(params);
ContactInfo contact = response.content().stream()
    .flatMap(block -> block.text().stream())
    .findFirst().orElseThrow().text();
IO.println(new ObjectMapper().writeValueAsString(contact));
```

The stream takes the first text block, and the final `.text()` call yields a parsed `ContactInfo` rather than a string. `writeValueAsString(contact)` then serializes it, producing output such as `{"name":"John Smith","email":"john@example.com","plan_interest":"Enterprise","demo_requested":true}`.